Priya, a freelance mobile developer, has agreed to put video meetings inside a tutoring company's iPhone app, and she wants to know in what order to build the pieces before she writes anything. The partner-built Zoom plugin in the anthropics/knowledge-work-plugins repository answers this in its Meeting SDK iOS lifecycle workflow guide, which lays out a core sequence of six steps.

The sequence opens with app launch and permission strategy. SDK initialization and auth callbacks come second, followed by the join/start decision branch as step three. Step four is in-meeting event wiring. The fifth step handles background/foreground transitions and interruption recovery, and the sixth is leave/end and cleanup. Priya can use these six steps as her build plan, so the work runs from the moment the app opens to the cleanup after a meeting ends.